A veterinary-records vendor has two automation jobs that administer its Claude organization: a long-running Python program and a short shell script. The developer plans to write a timer-based token refresher for both.

Only the shell script needs to handle tokens. Under Workload Identity Federation, a workload presents an identity token (a JWT) and receives an access token. When the workload uses the Anthropic SDK, as the Python program can, or the `ant` CLI, the client does this. It exchanges the identity token on the first request. Before the access token expires, it reads the identity token again and repeats the exchange.

A script that calls the API with curl has no such client. It must exchange the JWT for a short-lived `org:admin` bearer token itself, through the same token exchange that any other federated workload uses, and then send that token in the `authorization: Bearer` header.